Reading over a short fractions quiz that Claude drafted, a third-grade teacher wonders whether the line stating the standard is the official wording or a friendlier summary. If the quiz came from the `k12-check-for-understanding` skill in Anthropic's k12-teacher-skills repository, the skill's instructions call for the official wording. Its math reference file tells Claude that the `Standard` row of the meta block, the labeled rows describing the check, holds the verbatim standard statement retrieved in Step 2 of the skill, never paraphrased, together with its code.

The simpler wording goes in the items. The same file notes that standard wording is written for adults, so the meta block quotes it verbatim for the teacher, while the item says the same idea in the students' words, such as *find* in place of *determine*.